An operations lead at a design firm wants to know which of the company's chat projects saw activity last Tuesday. She is not after an organization-wide total; she wants the day broken down project by project.

The Claude API has an endpoint for this question, called Get Chat Project Usage. It returns per-project activity for a given day, which matches the breakdown she is asking for. Her developer sends a GET request to this path:

```
GET /v1/organizations/analytics/apps/chat/projects
```

Results use cursor-based pagination, meaning they arrive in pages and a cursor marks where the next page begins. The developer's script should therefore keep following the cursor until no pages remain, or some projects could be missing from her report. Anthropic documents Get Chat Project Usage under the beta organization analytics part of the Claude API.